Only a short list of newer models supports delivering a system-level message to a Claude Managed Agents session that is already under way. Whether the technique is available therefore depends on the model set in the agent's configuration. The event in question is `system.message`, which belongs to the `system.*` family of events that clients send. Its mid-session limit is separate from scheduled deployments, whose `initial_events` accept `system.message` even though a session's `initial_events` do not.